Which model has to support async tools when you create a Claude Managed Agents session (beta, header `managed-agents-2026-04-01`)? For the agent itself, it is the model in effect once configuration overrides are applied. An override that selects an unsupported model therefore triggers the `does not support async tools` error, even if the agent's original model was supported. The models of listed predefined agents are checked too, but the API doesn't check the advisor's model for async tool support.